Code Modernization, the Claude Code plugin for modernizing legacy systems, gathers its usage telemetry with five small hooks, each tied to a particular moment. One runs when a user types one of the plugin's commands. Another runs when a turn ends and the counts have changed. A third handles failures, meaning a tool call that errored or a model call that ended a turn. The fourth fires when one of the plugin's own scripts raises an error, and the fifth runs once per plugin version on each machine, at the start of a session.